# Exploring a saved transcript with jq

Assume `page.json` holds one response from the Compliance API's local session messages endpoint, which gives Claude Enterprise organizations transcripts of sessions run on users' machines. Messages are in `data`, each with `role`, `model`, `provenance` and `content`.

**List the block types.**

```bash
jq -r '.data[].content[].type' page.json | sort | uniq -c
```

Expect `text` (fields `text`, `truncated`), `tool_use` (`id`, `name`, `input`, `truncated`) and `tool_result` (`tool_use_id`, `name`, `is_error`, a `content` array of `text` entries, `truncated`). Other block types show up as `[<block type> content not shown]` placeholders.

**Show the serving model for verified replies.**

```bash
jq -r '.data[] | select(.role=="assistant" and .provenance==null) | .model' page.json
```

A `null` provenance means the Claude API captured and verified the content. The filter drops `client_asserted` messages: assistant history sent by the client that matched no captured response, with unverified authorship and a `null` `model`.

**Find connector (MCP server) calls in Cowork or Claude Code.**

```bash
jq -r '.data[].content[] | select(.type=="tool_use") | .name | select(startswith("mcp__"))' page.json
```

These products call each connector tool as `mcp__<server>__<tool>`. MCP calls and results, along with most server tool ones, use the standard tool block shapes.

**Find them in Claude Science.** The previous filter prints nothing, since Claude Science calls connectors from code run by its `repl` tool. Fetch with `tool_use_input_max_bytes=-1` so the 10,000-byte default doesn't cut the code early, then parse `input` and search it:

```bash
jq -r '.data[].content[]
  | select(.type=="tool_use" and .name=="repl" and .truncated==false)
  | select([.input | fromjson | .. | strings | contains("host.mcp(")] | any)
  | .id' page.json
```

This filter skips inputs that are still truncated, so review those separately. The matching `tool_result` contains connector output only if the code printed it.